After moving from a Mac to an Ubuntu machine, a game designer named Kofi presses a key combination to call up Claude from another window, and nothing happens. He also looks for the option that lets Claude operate his computer and doesn't find it.

Both observations relate to current limitations of Claude Desktop on Linux, which is in beta. Computer use isn't available on Linux, so that option is absent.

The key combination is Quick Entry, Claude Desktop's global hotkey, and its behavior depends on the kind of desktop session. Quick Entry works on X11. On native Wayland, it relies on the desktop's GlobalShortcuts portal. Kofi should first check which session he is running. If it's native Wayland, the hotkey depends on that portal, and an X11 session is the setup where Quick Entry works without that dependency.